**Q: If my tool schema for Claude lists no properties, who decides what the JSON keys are called?**

Claude does. With the open-ended schema `{"type": "object", "additionalProperties": True}`, the key names come from the model. The Claude Cookbook's recipe on extracting structured JSON with tool use (April 3, 2024; Anthropic Python SDK) gave `claude-haiku-5-5` this description: "The man is tall, with a beard and a scar on his left cheek. He has a deep voice and wears a black leather jacket." The `print_all_characteristics` tool came back with six keys, none of them listed in the schema:

```json
{
  "height": "tall",
  "gender": "man",
  "facial_hair": "beard",
  "distinguishing_marks": "scar on left cheek",
  "voice": "deep",
  "clothing": "black leather jacket"
}
```